A volunteer maintainer of an open-source astronomy library pasted together his first automation file and left out the part that says what the job is allowed to do. His run now fails with an authentication error.

He is using the Claude Code GitHub Action (anthropics/claude-code-action), and the first best practice in its FAQ applies: "Always specify permissions explicitly" in the workflow file. The FAQ also describes a case where a missing permission causes errors. With the default GitHub App authentication, the workflow must include `id-token: write`, because the Claude GitHub app requires the OIDC token in order to function.

The block he adds to his workflow looks like this:

```yaml
permissions:
  contents: read
  id-token: write # Required for OIDC authentication
```

If he prefers not to use the GitHub app, the FAQ says he can instead provide a `github_token` input for Claude to operate with.